**What `display: "omitted"` does to update text**

`display: "omitted"` is the thinking setting in force when a Claude API request sets no `display` value on a model that writes progress updates as `thinking` blocks, for example Claude Fable 5.1 or Claude Opus 5.5. Progress updates (beta) are Claude's notes between tool calls. Under `"omitted"` their blocks come back empty. Getting the text takes another setting, such as `display: "updates"` with the `thinking-display-updates-2026-08-18` beta, or `display: "summarized"`.